A brewery runs three agents (for stock, deliveries and tap-room orders), and all three call one protected MCP server. Its operator has finished the server setup, and the developer wonders what is left and whether doing it once covers everything.

In self-hosted Claude Managed Agents, the fitting feature is workload authorization grants (beta): the server signs a short-lived JWT identifying the agent and trades it for an OAuth access token. Granting access is the job of the agent's developer, and it is repeated for each agent that calls the MCP server, so three times here:

1. Declare the MCP server on the agent.
2. Have the authorization server allow the agent.
3. Create a vault and add a `wag` credential.
4. Check the creation response, and recreate the credential if a sent scope or tenant is missing or `null`.